"Can I just bring everything back up now?" asks the on-call engineer at a meal-kit company. He has renamed the databases so that the restored copy is the live one, and he wants the menu-planning agents working again.

The answer for self-hosted Claude Managed Agents is to start less than the full stack. After the restored database is swapped in, the old release's server starts alone, without its sandboxes. This leaves time to correct the restored records first, since agents, environments, vault credentials, sessions and environment keys are all back as they were in the backup. Starting the sandboxes comes later, and that step permanently deletes the `/workspace` files of sessions created since the backup.

He also checks the version he is returning to. If the old release is earlier than 0.16.0, it has earlier service and command names, and he must use those names from the server start onward.